A Java developer at a manufacturing quality-report platform imports batches of clients that have already been found eligible. The importer registers each client, then flags it in a later pass, and a crash between passes leaves some clients unflagged.

Claude Platform can create a user profile and mark it as eligible for Enterprise Frontier Safeguards (EFS) in one request. The create request needs two additions: the `platform-efs-attestation-2026-11-05` beta and the `policy_attestations` field. The field's name depends on the language: `policyAttestations` in Java and PHP, and `PolicyAttestations` in C# and Go.

In the SDK and the CLI, call the beta create method and pass that beta. So the importer calls the Java SDK's beta create method with `platform-efs-attestation-2026-11-05` and `policyAttestations`, and the second pass goes away. The same two additions apply when the client is getting zero data retention (ZDR).